A reliability engineer has sensor traces and production exports for the same week and needs a repeatable way to confirm that their clocks agree. The `root-cause-capa` skill in Claude for Manufacturing, a plugin in Anthropic's claude-plugins-official repository, gives Claude four steps to complete before any pattern check.

1. Convert every data source onto one zone-aware timeline, and name the zone in the output.
2. Apply the known per-source offset from the self-check, the clock difference that the `onboarding` skill measured.
3. Find at least one event visible in two data sources and confirm that they now agree.
4. State the residual uncertainty.

For the third step, the usual anchor is a production stop that appears in both the MES export and the historian. The result goes in the evidence appendix. If alignment cannot be verified, the skill tells Claude to refuse to correlate.